The spare desktop at a knitting-pattern marketplace holds the only copy of the designers' master files. A developer is about to use it to run the program that executes an agent's commands, trusting that program to fence the agent in.

It won't. In self-hosted Claude Managed Agents, that program is a worker, either an `ant beta:worker` command or an SDK worker. Workers take work from your server and run the agent's shell and file tools. The agent's `bash` tool is a real shell with the same permissions and network access as the worker process, and the worker does not isolate it. Whatever that process can read, change, or reach, the shell can too.

Isolation comes from what the worker runs in. When you start a worker yourself, run it in a disposable container or VM that holds nothing you need to protect. The desktop with the master files doesn't qualify.